**Q: We're a serverless shop and would like to host the Chat SDK × Claude Managed Agents research analyst as a function. What should we check first?**

A: Check the platform's duration cap. In this quickstart, the `/api/chat` route holds its response open for the whole research turn, which lasts minutes at a time, while serverless synchronous function limits are often measured in seconds. The quickstart gives two ways forward. You can verify that the platform allows long streaming responses before relying on it, or you can move the turn into a queue.